**Multi-country legal question. Can Claude answer it side by side with citations?**

Yes, through the jurisdiction-comparison legal artifact, one of the ready-made, editable templates in Anthropic's Claude for legal teams offering. You name the question and the countries or states that matter to you. Claude answers it for each jurisdiction in a single table and marks whether the answer there is yes, no or conditional. Every cell links to the law it relies on, which lets you trace any one answer back to its authority. It works for states as well as countries.